When the OAuth tokens for an MCP (Model Context Protocol) server change, the vault credential can be edited in place through the Claude API. The access token can be swapped for a new one of 1 to 8192 characters without control characters, and its expiry and refresh configuration can be changed too. The server address, `mcp_server_url`, can't be altered.

```json
{
  "auth": {
    "type": "mcp_oauth",
    "access_token": "NEW_ACCESS_TOKEN",
    "expires_at": "2030-06-01T00:00:00Z",
    "refresh": {"refresh_token": "NEW_REFRESH_TOKEN"}
  }
}
```

The fields `access_token`, `expires_at` and `refresh` belong to the `"mcp_oauth"` form of `auth` in the beta Update a Credential endpoint.